**Do I have to hand-edit a generated schema that Claude's API won't accept?**

*Our schemas come out of a code generator. I passed one along as the JSON output format and got a 400. Rewriting each by hand would be painful.*

Not necessarily. When the Claude API rejects a structured outputs schema with a 400 error, two kinds of content have to come out: features that structured outputs don't support, and any nonstandard keyword that the error names. Read the error message first, since a keyword named there is one to remove.

For unsupported constraints, an SDK may do the work for you. Most SDK helpers can transform a schema that uses such constraints. Not every helper does, so check the one for your language before relying on it.